`n_compactions * TRIGGER_THRESHOLD >= TOTAL_TOKEN_BUDGET` is the test in the token-budget pattern for threshold compaction, the beta Claude Messages API feature (`compact-2026-01-12`) that summarizes context at a token trigger. All three names are application variables. The left side multiplies the number of compactions so far by the trigger threshold, which yields an estimate of tokens consumed, not an exact count. In Python, with a 100,000-token trigger and a 3,000,000-token budget:

```python
TRIGGER_THRESHOLD = 100_000
TOTAL_TOKEN_BUDGET = 3_000_000
n_compactions = 0  # incremented on each compaction pause

over_budget = n_compactions * TRIGGER_THRESHOLD >= TOTAL_TOKEN_BUDGET
```